**Files and Skills in the Anthropic C# SDK: from beta shapes to GA shapes**

The Anthropic C# SDK moved its Files and Skills support out of beta in two steps, eight days apart. Version 12.41.0 (2026-08-19) brought the Files and Skills APIs to general availability (GA). That release also added the computer use and browser use toolsets and client helpers for reading the workspace ID from response headers.

Version 12.44.0 (2026-08-27) then aligned the beta services with the GA ones. `client.Beta.Files` and `client.Beta.Skills` stopped sending the dated beta headers `files-api-2025-04-14` and `skills-2025-10-02`. They began returning the same shapes as `client.Files` and `client.Skills`, with `Beta`-prefixed model type names under `Anthropic.Models.Beta`. One exception applied outside the SDK services: a raw HTTP request that still sends one of those headers keeps receiving the beta shape.

For Skills, the alignment replaced three per-method response types with one object. `client.Beta.Skills.Create()`, `Retrieve()` and `List()` had used `SkillCreateResponse`, `SkillRetrieveResponse` and `SkillListResponse`; after 12.44.0 they used `Anthropic.Models.Beta.Skills.BetaSkill`. Skill versions followed the same pattern, with `BetaSkillVersion` and `BetaDeletedSkillVersion` taking over from the `Version*Response` types.

For Files, the visible change was pagination. `client.Beta.Files.List()` began returning a `FileListPage` over a `FileListPageResponse` that carries `Data` and `NextPage`, and `FileListParams` began paginating with `Page` / `Ids`. The earlier form had `Data`, `HasMore`, `FirstID` and `LastID` on the response, with `BeforeID` / `AfterID` on the request. `Paginate()` did not change. The Skills list responses `SkillListPageResponse` and `VersionListPageResponse` lost their `HasMore` property in the same release.